Among its topics, Anthropic's on-demand webinar "Claude for Financial Services: Putting agents to work" teaches how to scope an agent to a specific role on a team. Scoping, as the session presents it, has three parts. The first is choosing the first workflow, the second is connecting the right tools and data, and the third is setting where the agent hands work back to the person.